Downloading a member-owned plugin's files with the Claude Enterprise Plugins API can leave an entry in the Compliance API Activity Feed, and repeated downloads can each leave their own. Such an entry holds IDs and no names: the key that made the request, shown as `api_actor`, along with the plugin, the marketplace it belongs to, the version and the owning member. The event type to look for is `claude_plugin_archive_accessed`.